Not every client has to arrange request-body fields for a turn that combines prompt caching with Resumable Messages (beta) on Claude Models on Google Cloud (Google managed). Some follow a simpler practice: if the turn began with a `max_tokens` of 8000, every resuming request also sends 8000, even though Resumable Messages ordinarily lets that field change. This practice replaces putting `messages` ahead of `resumption` and the other changing top-level fields, and it applies to exactly four SDKs, namely Python, Go, Java, and PHP.